A Claude Code session that refuses to go to the background may have an entry in its queue that can't move with it. Queued commands, `!` shell commands, and some messages, for example one carrying an IDE selection, keep the session in the foreground. Other queued messages aren't a problem: they follow the session into the background, where Claude handles them in sending order. The key that backgrounds the session is `←`, and the blocked case is flagged by a notice starting with `Cannot open agents`.